Blocklists, allowlists and lists each have tools of their own in one identity and fraud plugin in the Claude marketplace. The blocklist tools are `didit_blocklist_add`, `didit_blocklist_get` and `didit_blocklist_remove`. The allowlist tool is `didit_allowlist_add`, while `didit_lists_create` and `didit_lists_delete` cover lists. These six entries come from the tool list of a Model Context Protocol server called the Didit MCP server.